A design agency asks Lena to build a Windows meeting app whose window layout is their own. She wants to know what decisions and obligations that brings before she gives an estimate.

The zoom-meeting-sdk-windows skill, part of the partner-built Zoom plugin in Anthropic's knowledge-work-plugins GitHub repository, calls this a Custom UI meeting app. According to the skill, building one with the Zoom Windows Meeting SDK involves two main things. Lena chooses between an SDK-rendered and a self-rendered approach, using the decision guide at `concepts/custom-ui-vs-raw-data.md`. She also implements 13 Custom UI virtual methods, which are listed in `references/interface-methods.md`.

The skill suggests reading Custom UI Architecture first to see how SDK rendering works, then the rendering comparison, then the Custom UI Video Rendering example for complete working code, then the interface methods and the Build Errors Guide.